Work such as a weekly stakeholder update depends on context about projects and team discussions, and there are two ways to supply it. One is to hook up project management and communication tools, which Anthropic recommends for the best experience. The other applies when those tools are not connected: the user gives the context by hand. This guidance appears under the Data Sources heading in the README of the product-management plugin, part of Anthropic's knowledge-work-plugins repository.